**Q: Our dashboard charts `input_tokens` as prompt size. After we cached our Claude RAG agent it flatlined near zero. Broken metric?**

The field is accurate, but it isn't prompt size. In a prompt-cached Messages API request, `input_tokens` counts the tokens that come after the final cache breakpoint. The four-breakpoint pattern marks tools, instructions, RAG documents and conversation history, with the last `cache_control` on the final user message. Almost nothing follows that marker, so the value is near 0 on the first request and on later ones alike.

The rest of the prompt shows up in two other usage fields: `cache_creation_input_tokens` for tokens written to the cache and `cache_read_input_tokens` for tokens read from it. Print all of them with the Python SDK:

```python
print(response.usage.model_dump_json())
```